**Q: Outcomes and HIPAA: eligible or not?**

Not eligible. Outcomes, the beta Claude Managed Agents feature that has an agent self-evaluate and revise until its work meets a rubric, have no HIPAA eligibility. The status is broader than this one feature: it applies to all Managed Agents sub-features, so running a session without an outcome leaves the answer unchanged.

Keep this separate from zero data retention (ZDR), which has its own rule. Outcomes are not ZDR eligible either, but ZDR has an exception for self-hosted Managed Agents under Legacy ZDR. That exception concerns ZDR only. The terms apply to `/v1/agents`, `/v1/sessions` and `/v1/environments`.